**Q: What's the harm in giving a refresh token to an MCP client that never registered support for them? Worst case, it ignores the token, right?**

Being ignored is one of two costs that SEP-2207 identifies. This Model Context Protocol (MCP) proposal on refresh token guidance, created 2026-02-04 and now Final, argues against issuing refresh tokens to clients that don't support the `refresh_token` grant. The first cost is waste: the Authorization Server, which issues the tokens, spends resources tracking tokens that nobody will ever use. The second cost is exposure, since those tokens may pose security risks if they leak. A client without that grant either can't store the token securely or has no way to use it. Check the current MCP specification for binding requirements, because the SEP records the design as accepted.